`disableAutoMode`, when set to `"disable"` in any Claude Code settings file, makes the built-in starting permission mode `default` (Manual) rather than `auto`. The built-in starting mode is the one used when no flag or `permissions.defaultMode` setting picks a mode. `claude -p` runs and Agent SDK runs also have `default` as their built-in starting permission mode.